**Q: I have a finished screenshot image whose look I want to reproduce. Can the AppScreens plugin turn it into something I can edit?**

Yes. The screenshot-reference-match skill, included in the AppScreens plugin in the Claude marketplace, takes a reference you supply, either a screenshot or a piece of listing artwork, and rebuilds it as native editable AppScreens layers. The result is made of AppScreens' own layers, which you can then edit. The skill is meant for close matches, where the aim is to stay near the reference. The plugin's listing names Create with Agent and copied Inspiration references among the places such references come from.